# Questions from the help desk: Claude Code errors on Amazon Bedrock

**"I got 'on-demand throughput isn't supported'. What do I change?"**

Change how the model is named. Give Claude Code an inference profile ID for the model.

**"I suspect my region is the problem. How do I confirm that?"**

Start by checking model availability with the AWS CLI:

```bash
aws bedrock list-inference-profiles --region your-region
```

Next, set `AWS_REGION` to a supported region, for example `us-east-1`. Inference profiles are the option to consider for cross-region access.

**"The error begins `Bedrock streaming response has content-type`. Is that a region issue as well?"**

No, it points at a gateway or proxy between Claude Code and Amazon Bedrock that rewrote the `Content-Type` header of the streamed response. Claude Code refuses such a response and prints the value it received. Most often the value is `text/event-stream`, set by an integration that re-emits the stream as server-sent events. The message also names `CLAUDE_CODE_DISABLE_BEDROCK_CONTENT_TYPE_GUARD`. The fix is to have the gateway forward the `InvokeModelWithResponseStream` body and its `Content-Type` header unmodified.

**"The setup wizard says my models are `unreachable`, but inference works."**

Check your Claude Code version. Before v2.1.261, the credential lookup behind the wizard's model checks trusted only the runtime's default certificate store when you picked **Use credentials already in my environment**. Behind a TLS-inspecting proxy whose root certificate is only in the OS store, that produced the `unreachable` label or `unable to get local issuer certificate`. Update to v2.1.261 or later.